**Questions and answers about the /deposition-prep skill**

*What is it?* It is a skill in the litigation-legal plugin of Anthropic's claude-for-legal repository that builds a deposition outline from a template.

*What does the outline record before any questions appear?* Six fields come first: the deposition date, the witness's role, the witness posture, the applicable deposition rules, a one-sentence goal for taking the deposition, and the way this witness fits the case theory.

*Why does posture matter?* The template notes that posture drives question form. The options are adverse, friendly, neutral, and 30(b)(6) or state equivalent, the last being a corporate representative.

*How does the outline handle harmful facts?* A bad-fact section is laid out like a good-fact section, with a goal, documents and a question sequence. The goal is different: to obtain the witness's explanation on the deposing side's terms before the witness is prepped for trial.

*Which section is the most tightly drafted?* The template gives that description to the pivot fact sequence, which aims at the thing the case turns on. Every question there is yes/no and establishes one fact, in order to "build the box." The skill's topic-building step adds that question form in this sequence follows posture: tight closed leading for adverse witnesses, controlled open for friendly ones and mixed for neutral ones.

*Will it say how the witness will answer?* No. The skill prepares for likely answers and states that witnesses surprise.

*Who handles the deposition itself?* The attorney does. The skill describes the outline as a map that the attorney drives, and it leaves follow-up questions to the attorney's judgment in the room.